**Q: What has to go in the notes of a comps workbook built with Anthropic's comps-analysis skill?**

The skill, in the market-researcher plugin of the financial-services repository, requires a notes and methodology section with four components. Data sources and quality records where the data came from, what period it covers and how it was verified; the S&P Kensho, FactSet and Daloopa MCP data sources take priority if available, for better accuracy and traceability. Key definitions explain the metrics and time periods. Valuation methodology states how Enterprise Value was calculated, which growth rates were used and whether any adjustments were made, such as excluding one-time items. The analysis framework gives the investment thesis, the metrics that matter most and how readers should interpret the statistics.